**Q: I passed a flag to `claude agents` that a coworker uses every day, and all I got was `unknown option`. Did I mistype it?**

A typo is possible, but an older Claude Code build is another explanation. `claude agents` opens agent view, the single screen for dispatching and watching background sessions, and it rejects any flag that it doesn't yet support with an `unknown option` error. A flag that works on your coworker's newer version can therefore fail on yours.

Agent view is in research preview and has evolved quickly during that period, with flags and behaviors added release by release. On an older Claude Code version, expect other differences from the currently described behavior too. The interface and keyboard shortcuts may also keep changing as the feature evolves.